Target engagement does not equal degradation. That discovery came out of a project that failed to degrade a specific therapeutic target and went on to map which kinases are degradable instead. According to the Problem Inversion Strategies reference in Anthropic's Bio-Research plugin, the substitute goal had more impact than the original, since it yielded a general principle and validated the method. The reference draws this case from lectures, calls it the PROTAC story, and presents it under Strategy 2, Comparable Goal Substitution.